**Q: I suspect my server hiccups midway through a run, maybe garbage collection, but the MCP Inspector's totals smooth it over. Can I see results over time?**

Add `--load-interval <sec>`. The load-test summary then gains an `intervals` array, which buckets the run's calls by completion time, one entry per interval. Empty intervals are included, so a GC pause or a slow leak in the middle of the run shows up instead of averaging away.

```bash
mcp-inspector --cli <server> --method tools/call --tool-name search \
  --tool-arg query=mcp --load --load-duration 30 --load-interval 5
```

Each entry starts with `startMs` and `endMs`, followed by the same counts, rates, latencies and message tallies as the totals.